Installation-setting writes in the Claude Enterprise Plugins API, sent to `POST /v1/organizations/plugins/{plugin_id}/installation_settings/{target}`, are meant to go out one at a time for any given plugin. When several for the same plugin arrive together, the server handles them in sequence and can answer some with `503` without applying them. That response includes `x-should-retry: true`. Repeating the write is safe: wait a second or two, then send it again.